The engineer behind a due-diligence tool for acquisitions is filling in a budget spreadsheet. She plans to summarize contracts with Claude Opus 5.6, but the worked cost estimate she found from Anthropic has a column only for Claude Opus 5.5.

That column is usable as a guide, because the two models are priced identically on the Claude API. Claude Opus 5.5 charges $4.00 USD for each million input tokens and $20.00 USD for each million output tokens, and Claude Opus 5.6 has those same rates. Tokens are the units in which prompt text and generated text are counted and billed. One caveat belongs in the spreadsheet: token counts can differ between Claude Opus 5.5 and Claude Opus 5.6. Her price-per-token cells carry over exactly, while the totals borrowed from Claude Opus 5.5 remain approximate for Claude Opus 5.6.